The effort level attached to a set of Claude Code review findings is what Claude reports, and it may not match the level the review really ran at, because Claude Code never compares the two. The possible values are `"low"`, `"medium"`, `"high"`, `"xhigh"` and `"max"`, and the value can be left out. In the TypeScript Agent SDK it is the `level` field of `ReportFindingsInput`, the input to the `ReportFindings` tool available from Claude Code v2.1.196.